**High-resolution image support on Claude Opus 5.6**

High-resolution image support is automatic on Claude Opus 5.6. Relative to Claude Opus 4.6, 4.5 and 4.1, the long-edge limit goes from 1,568 to 2,576 pixels, and the visual token limit goes from 1,568 to 4,784. The change affects cost, since a full-resolution image can consume about three times as many tokens. Downsample images when you have no use for the added detail.